**Q: First time building an MCP client here! I'd love it to support one of the official extensions. What does the whole process look like?**

Adding extension support to a Model Context Protocol (MCP) client takes four steps:

1. Review the extension's specification, for example in the `ext-auth` or `ext-apps` repository.
2. Declare support in the `extensions` field of the `io.modelcontextprotocol/clientCapabilities` that your client sends in each request's `_meta`, and read the server's `extensions` from its `server/discover` response.
3. Implement the extension's protocol requirements.
4. Submit a pull request to update the MCP Extension Support Matrix, the community-maintained list of which clients implement which official extensions.

The second step has two halves because extensions are always opt-in: your client uses one only if both it and the server declare support.